Strip Profile is a use of the Investment Banking plugin for Claude that generates a strip profile of a company. The example prompt in the plugin's marketplace listing reads: "Generate a one-page strip profile for Target Corp for our pitch book". In that prompt, "Target Corp" is a placeholder company name, the requested length is one page, and the profile is meant for a pitch book.